**Q: How is a team of coding agents organized? Who does what?**

Anthropic's 2026 Agentic Coding Trends Report describes a multi-agent hierarchical architecture. The developer directs one agent, called the orchestrator, which has four jobs: task decomposition, work distribution, result synthesis and quality control. Beneath it sit four specialist agents:

- Specialist A handles architecture and design.
- Specialist B handles implementation and coding.
- Specialist C handles testing and validation.
- Specialist D handles review and docs.

These specialists work in parallel, and each one has its own dedicated context. The orchestrator coordinates them and then synthesizes their results into integrated output.